**Q: Tests are written. How much should Claude Code implement at once?**

Just enough code to make one test pass at a time. Anthropic's guide on scaling agentic coding advises implementing features incrementally, which means breaking the request into small, testable chunks rather than asking Claude Code for the whole feature. The guide's example is an authentication feature built in three steps: start with basic login validation, then add password hashing, then add session management. This advice is part of the test-driven development approach that the guide recommends for giving an agentic coding tool guardrails and clear success criteria.